**The Create key form for Claude CMEK**

**Create key** in the Google Cloud console makes the Cloud KMS key for Claude's customer-managed encryption keys (CMEK). It is reached from the Key management page after opening a key ring or creating one in a location such as `us-east5`. Besides a name, the form takes these selections:

| Setting | Value |
|---|---|
| Protection level | HSM |
| Key material | Generated key |
| Purpose | Symmetric encrypt/decrypt |
| Algorithm | Google symmetric key |